Suppose Claude requests three lookups in one Messages API response and the permit lookup fails while the project status and weather lookups succeed. To keep the two successful outputs, the application returns the failure to Claude as a tool result, next to the others. Otherwise the error that the code raised goes unhandled, the loop that runs the tools halts, and the good results disappear with it. An exception that nothing catches is the hazard to guard against in parallel tool calling.